During a design review, a security architect at a manufacturing firm asks a basic question: when an outside monitoring product shows information about how employees use Claude, where does that information come from, and what does it contain?

It comes from the Claude Compliance API, which powers all of the integrations between Claude and security and compliance tools that Anthropic introduced on May 21, 2026. The API gives enterprise security and compliance teams programmatic access to two types of data. The first is conversation content from Claude Enterprise, including chats, uploaded files and projects. The second is activity events, which are user logins, admin actions and configuration changes, across both Claude Enterprise and the Claude Platform. The architect can record these two data types, with their different product coverage, as what the API makes available.